A generic checklist of history-editing mistakes is not much help to the developer of a farm irrigation scheduler on Opus 5.5. He cannot tell which items apply to his code, and his last attempt changed six things at once with no clear result.

The `preserved-thinking-migration` workflow in the `/claude-api` skill works on his specific harness. Opus 5.5 has preserved thinking, meaning the Claude API requires replayed `thinking` blocks to match the conversation recorded in their `signature`. The workflow proceeds in four moves:

1. Find which edits this harness actually makes.
2. Prove each one with the API's own response.
3. Fix them one at a time.
4. Prove each fix the same way, from the API's response.

Because the evidence comes from the API, a suspected cause such as trimmed sensor readings is confirmed before any code changes.